Suppose a script has to administer an Anthropic organization: look after its workspaces, members and invites, pull its activity records, or produce usage and cost reports. Those tasks go through the Admin API, the Compliance API and the Usage and Cost Analytics API respectively. The script authenticates with an Admin API key or an admin token, and the choice matters, because not every credential covers every one of these tasks.